**Partial Results and Repeated Events in Zoom Integrations**

The Zoom plugin is a Claude plugin for planning, building and debugging Zoom integrations. It lives under `partner-built/zoom-plugin` in Anthropic's knowledge-work-plugins repository on GitHub. Among its REST API troubleshooting files is `common-issues.md`, which covers three topics: pagination, token expiry and scopes, and webhooks. The file complements `common-errors.md`, which covers HTTP codes and Zoom error codes, and it lists `token-scope-playbook.md` as further reading.

Two of those topics concern how much data an integration actually receives.

Pagination is the practice of returning a long list in several smaller responses. According to `common-issues.md`, Zoom REST API endpoints do not share a single pagination scheme. Some use `next_page_token`, and others use `page_number` together with `page_size`. A developer therefore cannot assume that paging code written for one endpoint fits another. The file adds a warning tied to account size: for large accounts, code should always be written defensively for partial results.

Webhooks raise the opposite concern. A webhook is a notification that a service sends to an application's endpoint when an event occurs. The file states that Zoom webhooks have at-least-once delivery, which means that the same event may arrive more than once. Its advice is to design idempotent handlers, that is, handlers that produce the same outcome whether an event is processed once or several times.

In the first case an integration may hold less than the whole result, and in the second it may see one event repeatedly. The Zoom plugin's guidance asks for code that tolerates both.